When a customer support conversation starts in chat and moves up to live video, an Android app can carry session context and metadata along from the record in the customer relationship management (CRM) system. This chat-to-video pattern is written up as a high-level Zoom Video SDK scenario in the Zoom plugin for Claude, in the partner-built part of anthropics/knowledge-work-plugins on GitHub. Its name there is support escalation with media.